`getUser`, in `src/bot.ts` of the Chat SDK × Claude Managed Agents quickstart, is the app's auth boundary, and the demo version trusts every caller. That is why the server binds to loopback by default. It should be replaced with a real session lookup before `HOST`, the bind address setting, is set. Any deploy that ships before the replacement should keep platform-level access protection on. The quickstart's `skill.md` covers this under "getUser is the security boundary".